**Q: I've written the abort check in my TypeScript MCP tools. A colleague says our fastmcp tools can skip it. True?**

True, on one condition: the handler must be properly async. The server-capabilities reference of the `build-mcp-server` skill, in Anthropic's `mcp-server-dev` plugin, says fastmcp handles cancellation through asyncio cancellation, so a properly async handler needs no explicit check.

Your TypeScript check should stay. Long-running tools should honor cancellation by checking the SDK-provided `AbortSignal`, which the handler reaches as `extra.signal`. The reference's example tests it on every pass through the loop and throws once it has been aborted:

```typescript
async (args, extra) => {
  for (const item of items) {
    if (extra.signal.aborted) throw new Error("Cancelled");
    await process(item);
  }
}
```